**Why reconnecting doesn't clear a Microsoft 365 permission error in Claude**

Suppose Claude returns a permission error when asked to list someone's teams, and reconnecting changes nothing. Once a Microsoft Entra tenant has approved the Microsoft 365 connector, Microsoft stops presenting the consent screen, so a new connection brings no new permission with it. The feature keeps failing until the tenant approves what it needs, here `Team.ReadBasic.All`. The same pattern applies to any permission that Anthropic adds to the connector.